**The least code that consumes a Claude stream asynchronously in Java**

For a quick experiment that logs every chunk of a Claude response without blocking, one expression is enough in the Anthropic Java SDK. Switch the client to async mode, start the stream, and supply a lambda to `subscribe()`.

```java
client.async().messages().createStreaming(params).subscribe(chunk -> {
    System.out.println(chunk);
});
```

Nothing in this version handles a failure or marks the moment when the stream completes. An application that needs either one adds `onCompleteFuture()` to the chain or replaces the lambda with an `AsyncStreamResponse.Handler`.